A customer-managed encryption key (CMEK) attached to a workspace on Claude Platform on AWS does not take over what the workspace stored earlier. That existing data stays under Anthropic's key, which makes a new workspace the ideal place to attach your AWS KMS key. Two firm rules also govern the choice of workspace: it must not have a key attached yet, and it must not be the Default Workspace.